A student set the plain letter E to open her external editor in Claude Code. Now the letter never appears when she writes a message at the main prompt, although it types fine in the `Other` answer to Claude's questions. Her `~/.claude/keybindings.json` maps `"e"` to `chat:externalEditor` in the `Chat` context, which covers the main chat input area.

The two places treat keys differently. At the main prompt, Claude Code matches every key against the active contexts, such as `Chat`, and types the key only when no binding takes it. Her binding takes every E. Text fields inside dialogs or panels instead receive printable keys pressed without Ctrl, Alt or Cmd.

Adding a modifier frees the letter:

```json
{
  "bindings": [
    {
      "context": "Chat",
      "bindings": {
        "ctrl+e": "chat:externalEditor"
      }
    }
  ]
}
```

Claude Code applies the change without a restart.